**At what level does HIPAA readiness switch on? I was hoping to mark individual workloads as exempt.**

It is enforced for the whole organization. Once HIPAA readiness is enabled for a Claude API organization, every workload in that organization falls under it, including ones that have nothing to do with protected health information. Those non-HIPAA workloads might then receive `400` errors when they use features that aren't HIPAA eligible.

The same organization therefore can't serve both kinds of traffic. Put workloads that don't require HIPAA readiness in a separate organization, and keep the HIPAA-enabled organization for the ones that do.